# Help desk conversation: "Claude isn't working in my slides"

A support technician helps a colleague with Claude for Google Workspace, the sidebar extension for Google Docs, Sheets, and Slides that is in beta for Pro, Max, Ultra, Team, and Enterprise plans.

**Colleague:** I use the Google Drive connector at claude.ai. Isn't this the same thing?

**Technician:** No. The Google Workspace connectors let Claude search your Drive, Gmail, and Calendar from claude.ai, and Claude in Chrome works across web pages. This extension sits inside one particular file and edits it.

**Colleague:** It was installed this morning, but my deck has no Claude under Extensions.

**Technician:** Reload the deck. Only files opened after the install show the extension. Then press Alt+/, or Option+/ on a Mac, and type "Claude" to jump to it. If it's still absent, make sure you're on the Google account it was installed for, and we'll have the Workspace admin confirm it's installed or allowlisted for you.

**Colleague:** The reload worked. Now I send a message and nothing happens.

**Technician:** Are you in Firefox? Firefox, or a browser with strict tracking protection, can block the sidebar from talking to the document. Use Chrome, Edge, or Safari. People already on one of those should reload the file and reopen Claude.

**Colleague:** I moved to Chrome, and every action fails.

**Technician:** That usually means the browser is signed in to several Google accounts. Open the deck in a window with only one account, such as a separate Chrome profile, and start Claude again from the Extensions menu.